`utilization_precise` was added to the `get_usage` response in version 0.3.335 of the Claude Agent SDK for TypeScript. It appears on the rate-limit windows and on the `model_scoped` rows, and gives the same utilization percentage to one decimal place. The field is present only when the server sends it, so code should handle its absence.